**How much of the prompt cache do I lose if I adjust thinking parameters partway through a Claude API conversation?**

You always lose the messages cache. Whether you lose more depends on the model. Prompt caching covers three levels in order, `tools` → `system` → `messages`, and some models render the thinking configuration ahead of the tools and system prompt. On those models, changing thinking parameters invalidates the tool and system caches as well.

For planning purposes, treat the messages cache as the minimum loss on any model, and all three levels as the loss on a model that places the thinking configuration first. Keeping thinking parameters the same across requests avoids this cause of invalidation.